**Q: My scripts store the `mem_...` value of a memory that I manage with the Anthropic Terraform provider. If I understand it correctly, that value survives when the memory is renamed to a new path. Can you confirm?**

You have it right. The read-only `id` attribute of `anthropic_beta_memory` is the memory's unique ID, in the form `mem_...`, and it stays the same when the memory's path changes. A document that goes from `/runbooks/flaky-jobs.md` to another path in its memory store keeps the ID that it had before.

That ID is also the value you pass to retrieve, update or delete the memory. Scripts that hold the `mem_...` ID can therefore keep addressing the same memory after a path change.